An approval policy, a security boundary and a UX surface all belong to the application, and Claude does not know any of them. In a Claude API agent the work is divided: Claude produces tool calls, and code on the developer's side handles each one. What that code is able to do depends on how the calls are shaped. The name for this handling code is the harness.